**Q: One subagent in my Claude Managed Agents session went off track. I sent `user.interrupt` and everything stopped. How do I halt only that one?**

Name its thread. In Claude Managed Agents (beta), a `user.interrupt` event without `session_thread_id` interrupts every non-archived thread in the session, and that includes the primary thread. Adding `session_thread_id` narrows the interrupt to the session thread you specify, which is where that agent works. In the Python SDK, with `thread` as the subagent's thread:

```python
client.beta.sessions.events.send(
    session.id,
    events=[{"type": "user.interrupt", "session_thread_id": thread.id}],
)
```

A workflow run's thread is an exception: an interrupt that names one stops nothing.